The Data retention page, at platform.claude.com/data-controls/retention, is where Anthropic Human Review is configured for a workspace on Claude Platform. Anthropic Human Review is the review of automated safety monitoring findings by a small team at Anthropic. The person making the change goes to the page as an Organization Admin, and the change can take up to 2 hours to apply. The same page holds the workspace policy, which enforces Anthropic Human Review settings across the organization's new workspaces.